# What Claude Is and What It Produces

Anthropic's product overview for Claude describes it as more than an AI assistant. In Anthropic's wording, Claude is "a helpful, intuitive, and powerful collaborator you can put to work on real tasks, not just questions." The working pattern has three parts: the user points Claude to the files and tools it may access, states a goal or outcome in plain language, and then reviews, edits and signs off on the documents, spreadsheets or slides that come back.

**Range of work.** Anthropic lists routine jobs, such as updating metrics or consolidating feedback and data, alongside large projects such as audits. Other common uses are first drafts and editing, briefs built from meeting notes or account records, reconciling data from different sources into a spreadsheet or dashboard, and pulling information into slides. For coding, the overview sends readers to Claude Code.

**What Claude can reach.** Five kinds of access support this work:

- web search for current information
- connected apps, including interactive MCP apps
- files and folders already on the user's desktop
- browser use, through Claude in Chrome and the built-in browser
- computer use, a beta feature that lets Claude see and use the screen

**What comes back.** Results take three forms. The first is finished work, delivered as polished files that remain editable and are ready for review. The second is Artifacts, Anthropic's name for shareable, on-brand designs, slides and documents; a user can edit one by hand or tell Claude what to change. The third is interactive visuals, meaning charts, diagrams and similar items built inside the conversation itself.